**Q: I just installed Anthropic's productivity plugin. What does `/start` actually do?**

A: The `start` skill, part of the productivity plugin in the anthropics/knowledge-work-plugins GitHub repository, initializes the plugin's task system and memory system and then opens the unified dashboard. Its description names three situations for using it. The first is setting up the plugin for the first time. The second is bootstrapping working memory, the file where Claude keeps notes on your people, terms and projects, from a task list you already have. The third is decoding the shorthand in your todos, meaning nicknames, acronyms and project codenames. The plugin is primarily designed for Cowork, Anthropic's agentic desktop application, and it also works in Claude Code.